Tickets can be routed at the moment your code fetches them, with no webhook event from the support ticket system acting as the trigger. A schedule that you set determines when the code retrieves the newest tickets, and the Claude-based routing script handles them right then. How soon a ticket gets routed therefore follows from how often the retrieval runs. Among the two ways to integrate Claude ticket routing into a support workflow, this is the pull-based approach.